A share of 65% of team members said they use AI either "everyday" or "often" to increase productivity and effectiveness, according to an Anthropic customer story. Contributing to that figure were "AI school" learning materials from an internal education team and Slack channels where employees share AI successes, regularly posting videos that show what they did with Claude. The company is the design platform Canva, and its education team is called Canva University.